**Mac users cannot pick any project folder**

Two designers on Macs file help desk tickets: Claude Desktop will not let them choose a project folder, while their colleagues on Windows have no trouble. The agency's Claude for Government administrator had recently restricted folder choices and typed in only Windows paths.

The cause is the **Allowed workspace folders** list under Sessions and access on the **Config** page, which sets the folders members can pick as a project folder in Claude Desktop. A list with only Windows entries leaves Mac users with no allowed folder. The administrator can fix it by adding a Mac path alongside the Windows ones, or by adding an entry that starts with `~`, which stands for each member's home folder on both Windows and Mac. An entry such as `~/ClaudeWork` therefore serves both groups.